After her team moved a reporting service to a new address, Mei updated its entry in Claude Code and resumed yesterday's session, where a long report was still pending. The report's `/tasks` entry now starts with `server '<name>' was reconfigured to a different transport since this task was created`.

That report is an MCP task, a long Model Context Protocol tool call that runs on the MCP server, and the message means Claude Code can't reach it with the changed configuration. The fix is to put back the server's earlier connection settings and then resume the session again. Those settings include things such as the URL, command, args, env, headers, or timeout. While the message shows in `/tasks`, the job may still be running. Like other configuration messages, it remains on the entry even after contact returns.